**Q: In a managed MCP server's tool policy for Claude Desktop on 3P, `allow` means the tool always runs with no checks, correct?**

That overstates it. In the `toolPolicy` of a `managedMcpServers` entry (the key through which an organization pushes MCP servers to users), `allow` pre-approves the tool, with three limits.

First, the pre-approval does not apply in Code. Second, Auto mode's safety check still applies to an allowed tool. Third, some tools need more than a wildcard such as `"*": "allow"`. GitHub tools that cannot be undone, and Microsoft 365 tools that send or schedule, are pre-approved only by an exact name set in MDM or the Admin Console. If you want one of those pre-approved, spell out its full tool name in one of those two places.